**Limits on `organization_id` for other keys**

`organization_id` on List Plugin Installation Settings (Claude API Plugins API, Claude Enterprise organizations only) can name a different organization only for a `read:org_audit` or `read:compliance_org_data` key created for all of a parent organization's linked organizations. Any other key may pass only its own organization's ID, and naming another organization returns a 404. The parameter is optional in general, but a key with no organization of its own must always pass it.